Browsing data in Prisma Studio, handling backups and connection strings, and managing schema migrations are database tasks that can be requested from within Claude Code. Creating and configuring a database belongs to the same group, as does executing a query and analyzing what it returns. All of these are named among the key capabilities of the Prisma plugin in the Claude plugin marketplace.